**Claude returned `stop_reason: "tool_use"`. What are the steps from here if I handle it by hand?**

For client tools (ones your code executes) in the Claude API, the manual loop goes like this:

1. Execute the tool named by each `tool_use` block, giving it that block's `input`.
2. Build a new request that retains all earlier messages, then append the response's `content`, unmodified, as an `assistant` message.
3. Append a `user` message holding a `tool_result` block for every `tool_use` block.
4. Send it with the same `tools` you used in the first request. Claude draws on the results to carry on with its response.
5. Check the new `stop_reason`. If it is `tool_use` again, go back to step 1.

Other stop reasons need their own handling outside these steps.